# Memo: who should sign up for a separate Claude Console organization

**Background.** A company with an existing Claude Console organization has a subsidiary that is a different legal entity and wants its own billing. Either reason is a case for a fully separate organization. That organization is independent of the first, with its own members, billing, and Workspaces (the spaces where teams separate API resources by use case).

**Recommendation.** The person who will own the subsidiary's organization should complete the signup, because the role of Primary Owner goes to whoever signs up.

**What the owner does.** Signup uses a work email address that isn't already registered with Anthropic. The options are "Continue with Google" and "Continue with email," plus "Continue with SSO" for domains that use single sign-on. A verification link arrives in that inbox. The organization details form follows, so the owner should have these ready:

- organization name
- entity type
- country
- intended use

Choosing "Complete setup" creates the organization, which comes with a default Workspace, and takes the owner to its Console.

**What comes next.** The Primary Owner can invite members and give them roles such as Admin, Billing, and Developer on the Members page (platform.claude.com/settings/members). The subsidiary's payment method is added on the Billing page (platform.claude.com/settings/billing).